**Three ways a drafted customer reply tends to fail**

A reply that Claude drafts for a small business owner can sound corporate when it should sound like the owner, can leave a missing piece of data to a footnote, or can rest on the wrong order when one customer has several PayPal transactions. Anthropic's small-business plugin names these three as the likeliest failure points of one of its skills and records them in a dedicated reference file. That skill is ticket-deflector, and the file, titled "Gotchas — ticket-deflector", is kept in the anthropics/knowledge-work-plugins repository on GitHub.